Nearly every weather chart that a sailing-forecast app processes gets escalated: a model at low effort starts the job, then asks a stronger model for help. The bill has gone up rather than down. This pattern is the advisor setup on Claude Managed Agents, where an executor model does the work and consults a stronger advisor model.

A consult that fires on most tasks costs more than running the stronger model itself. On the Chartography chart-reading benchmark, on August 30, 2026, a low-effort Claude Opus 5 executor consulted a Claude Fable 5.1 advisor on 88% of tasks. It scored 65.0 (runs of 63.0 and 67.0) at $0.47 USD a chart. Claude Fable 5.1 alone at `medium` effort scored 67.5, a match within run-to-run noise, and the pairing cost about 1.8 times as much per task. With consults this frequent, the app's developer should test the stronger model alone.